While debugging an event-ticket monitoring agent, a developer prints the full connection string of her hosted browser session, and lets connection exceptions flow back as tool output. It helps her trace failures, but both habits leak.

With a hosted browser provider behind the browser toolset in the Claude Python and TypeScript SDKs (beta), two values need guarding: the provider's API key and the session's connection URL. The URL matters because a key can be embedded in it. Neither value belongs in logs, in tool results, or in error text, so she should strip them from all three.

She should also check whether the provider records sessions. A recording is a further copy of everything Claude saw and typed during the session, and the provider's retention terms govern it. Reading those terms tells her what applies to that copy.